**Q: My understanding is that a Zoom user who hasn't authorized my Zoom App still shows up with a name and role, but nothing personal. Have I got that right?**

That's correct. A Zoom user who hasn't authorized your app is in what the Zoom Apps SDK's guest mode calls the Authenticated state, the middle of three states between Unauthenticated and Authorized. The Guest Mode example in the Zoom plugin from Anthropic's knowledge-work-plugins repository says that `getUserContext`, the call that describes the current participant, returns name and role for this user but no personal data. API use is restricted as well: the app has read-only context. Full user data and all APIs become available only in the Authorized state.